A coworking-space concierge bot sorts its member records from Claude Platform by last-modified time and re-examines only the newest ones. A member whose limit from Anthropic ended days ago still appears as limited in the staff view.

The shortcut leans on `updated_at`, a timestamp on each user profile (the Claude API's record for an end customer). Changes to `enforcement_status` and `enforcement_actions`, the fields that report restrictions and bans, don't reliably update it, so openings and endings can both slip past.

Compare the fields themselves. At regular intervals, list user profiles with `enforcement_status[]=restricted` and `enforcement_status[]=banned`, request pages until `next_page` is `null`, and check both fields against the previous run. A profile that drops out of the list either shows no open action or was deleted. Anthropic sends no webhook events for these changes.